A freelance developer watches his usage closely. His Claude Code session has grown long, with many files read, and he avoids small clarifying questions because he assumes each one carries the full cost of everything said so far.

For questions about what the session already contains, `/btw` is the low-cost route. It asks a side question without adding to the conversation history:

```
/btw which test did you say was flaky?
```

While the conversation's prompt cache is warm, a side question in the terminal overlay about the main conversation costs little beyond the answer itself. That statement has conditions: the cache has to be warm, the question is asked in the overlay, and it concerns the main conversation. Since side questions have no tool access, the answer comes only from what is already in context.